**Q: New to the Python Agent SDK here. I have a fleet of agents with shared instructions, and I'd like them to share the cached system prompt too. Could you show me how?**

Put the shared instructions in `append` and add `"exclude_dynamic_sections": True` to the `claude_code` preset dictionary. This needs `claude-agent-sdk` v0.1.58 or later.

```python
import asyncio

from claude_agent_sdk import query, ClaudeAgentOptions


async def main():
    async for message in query(
        prompt="Triage the open issues in this repo",
        options=ClaudeAgentOptions(
            system_prompt={
                "type": "preset",
                "preset": "claude_code",
                "append": "You operate Acme's internal triage workflow. Label issues by component and severity.",
                "exclude_dynamic_sections": True,
            },
        ),
    ):
        ...


asyncio.run(main())
```

The Claude Agent SDK now keeps only the static preset and your `append` text in the system prompt, so identically configured agents reuse one cache entry. Per-user context goes into the first user message, where instructions carry marginally less weight.